A security engineer named Yusuf is asked to approve a tool that lets Claude Code check its own work. He needs to explain to management exactly when checks happen and how deep each one goes, since a single scan at the end would not satisfy him.

The security-guidance plugin reviews Claude's work at three points:

- **On each file edit:** a fast pattern match for risky calls, with no model call.
- **At the end of each turn:** a background model review of everything that turn changed. A turn is one round in which the user sends a message and Claude works and replies.
- **On each commit or push Claude makes:** a deeper agentic review that reads surrounding code.

Yusuf notes that the second and third layers diff against git state and skip silently outside a git repository, while the first works anywhere.